How much of a case analysis memo Claude fills in for a clinic student depends on a setting in the supervisor's guide for that practice area. The setting is `pedagogy_posture`, stored in `~/.claude/plugins/config/claude-for-legal/legal-clinic/guides/<practice-area>.md`, and its options are `guide`, `assist` and `teach`. A missing file and a file that sets no posture lead to the same result, `guide`. Reading this value is the pedagogy check in the `memo` skill of the legal-clinic plugin from Anthropic's anthropics/claude-for-legal repository.